**Running Claude Code's own processes through a corporate launcher**

An organization with a launcher such as `/opt/corp/launcher` can have Claude Code (v2.1.208 or later) use it as an argv prefix for processes started from the Claude Code binary, including the background service hosting agent view sessions. That service runs detached, so the value belongs in the `env` block of user settings or managed settings, where the service inherits it, and a shell export is the wrong place. Project settings and local settings are not able to supply it, and Windows ignores it. The environment variable to set is `CLAUDE_CODE_PROCESS_WRAPPER`.